If an agent that Claude generated falls short, the prescribed fix is a manual edit of the agent file followed by another round of validation and testing, once the author has worked out what is missing or wrong. Attention goes to the naming of trigger scenarios, which appear both in `description:` and under "When to invoke". It also goes to making the system prompt more specific, the process steps clearer and the output format better defined. This loop is "Iterating on Generated Agents" in plugin-dev's AI-Assisted Agent Generation Template (anthropics/claude-plugins-official).